**`FileUploadParams.file(...)`: what goes in there?**

*Anthropic Java SDK. I have `/path/to/file.pdf` locally. What type wraps it, and what comes back from the upload?*

Wrap it in `com.anthropic.core.MultipartField`, the class through which the SDK's methods accept files. Open the path as an `InputStream`, give it a content type, and hand the field to the params builder:

```java
import com.anthropic.core.MultipartField;
import com.anthropic.models.files.FileMetadata;
import com.anthropic.models.files.FileUploadParams;
import java.io.InputStream;
import java.nio.file.Files;
import java.nio.file.Paths;

FileUploadParams params = FileUploadParams.builder()
    .file(
        MultipartField.<InputStream>builder()
            .value(Files.newInputStream(Paths.get("/path/to/file.pdf")))
            .contentType("application/pdf")
            .build()
    )
    .build();

FileMetadata fileMetadata = client.files().upload(params);
```

The call `client.files().upload(params)` performs the upload and returns a `FileMetadata` object. Both `FileMetadata` and `FileUploadParams` live in the `com.anthropic.models.files` package, while `MultipartField` comes from `com.anthropic.core`.